An agronomist advising fruit growers is weighing whether to rely on a research tool inside Claude. Her worry is how results get chosen. A search can turn up many papers, and she wants to know what decides which ones rise to the top.

For Scite, the Claude marketplace listing gives an answer. It says that behind the scenes, Scite uses a proprietary citation-based ranking model, meaning Scite's own model that ranks research using citations. According to the listing, this model prioritizes trustworthy, validated research, and its purpose is to help users move beyond claims to evidence. The agronomist should read this as Scite's description of its own product. What she learns is that citations are the basis of the ranking and that the stated priority is validated work, which she can keep in mind when she reviews the studies in an answer.